Ingrid looks after an open-source project and wants its tests run every night and new issues sorted every morning. Her workaround so far is to leave a Claude Code session open and hope it is still there the next day.

The tools she has been considering all share one limit. `/goal` continues until a completion condition is met, `/loop` repeats on a time interval, and a Stop hook continues after each turn until a script or prompt decides otherwise. All three keep the current session running between prompts.

Work that should run independent of any open session, such as nightly tests or morning triage, belongs in scheduled tasks. Claude Code's scheduling options include cloud scheduled tasks and Desktop scheduled tasks. Ingrid moves both recurring jobs to scheduled tasks and keeps `/goal` for long jobs inside a session she has open.